**Q: How do I file an MCP SEP? I'm not in the GitHub org.**

A Model Context Protocol (MCP) Specification Enhancement Proposal (SEP) starts as a file in the specification repository, `modelcontextprotocol/modelcontextprotocol`. Copy `seps/TEMPLATE.md` to `seps/0000-<slug>.md` and fill it in. The proposal is then opened as a pull request against that repository with a title of the form `sep: <description>`, for example:

```
sep: propose task cancellation
```

Your membership status changes who opens it. Authors outside the `modelcontextprotocol` GitHub organization ask the working group's leads or the SEP's sponsor to open the pull request and name them as the author.